"The AI-native SDLC playbook" on Claude Academy is intended for engineering leads, platform leads, and security leads. Two conditions describe their organization: it already uses Claude Code, and its approval gates, reviews, and handoffs still run at human speed. The course shows these leads how to bring Claude into each stage of the software development lifecycle (SDLC).